**Created a session, agent sits idle. Is there a way to kick it off at creation time?**

*First week with Claude Managed Agents, and I'm firing off background jobs.*

Pass `initial_events` in the body of `POST /v1/sessions`. This option arrived on July 22, 2026, and it seeds the new session with events as part of creating it. When the list is non-empty, the agent loop starts within that same call, so the separate send-events request that would otherwise begin the work is unnecessary.

Two limits applied. The list could contain up to 50 events, and the accepted types were `user.message` and `user.define_outcome`. For a background job, putting the task in a `user.message` event inside `initial_events` is enough to get the agent running.